An administrator may want Claude Code to refuse to launch whenever its command sandbox can't be set up. That behavior, tied to the sandbox's startup check, holds everywhere except in an Anthropic-hosted environment. The switch for it is `"failIfUnavailable": true`, nested in the `sandbox` object rather than at the top level, as in this `managed-settings.json` fragment:

```json
{
  "sandbox": { "enabled": true, "failIfUnavailable": true }
}
```